**I just incorporated last month and a friend told me to apply to Claude Startups. Can I still get in, and if not, how will I know when I can?**

Not at the moment. According to Anthropic's page for Claude Startups, its program for early-stage founders building on Claude, interest has been "far higher than we expected." The current cohort is full as a result, and new applications are not being accepted for now. To learn when that changes, subscribe to the Claude Startup newsletter, which announces when applications open for the next cohort. The newsletter also carries founder stories, playbooks, and product news for startups building on Claude.